**Q: In Claude Code, will `claudeMdExcludes` stop Claude from opening our generated code and vendored libraries?**

That job belongs to a different setting. `claudeMdExcludes` excludes CLAUDE.md instruction files, typically those of packages you never work in, so they never load into context. To block Claude from opening build output, generated code and vendored dependencies, add `Read` deny rules in `permissions.deny`.

The two are independent, so one repository can use both. Here is an exclusion for another team's package, kept personal in `.claude/settings.local.json`:

```json
{
  "claudeMdExcludes": [
    "**/packages/web/CLAUDE.md"
  ]
}
```

Patterns are globs matched against absolute file paths, which is why this one begins with `**/`. If you create that file by hand, add it to your gitignore yourself.